# Captured, asserted, generated: where transcript messages come from

When the Compliance API returns a local session transcript (a Claude Enterprise user's conversation on their own machine, in a product such as Cowork or Claude Code), it reconstructs the conversation from captured Claude API calls. Not every record has the same origin, and two fields reveal the difference.

The first is `provenance`. In the common case it is `null`, which means the Claude API captured the content and it is verified. Otherwise it is an object whose `type` names the exception. `content_unavailable` says the content cannot be returned. `client_asserted` labels an assistant message that the client sent as conversation history and that matched no captured response, so nobody has verified who wrote it. `synthetic_marker` labels a record the endpoint made itself, such as `[system prompt content not shown]`. Marker and client-asserted messages open with a bracketed explanatory `text` block flagged `truncated: true`. All of these records are present but unavailable or unverified, not missing, and a reader should tolerate `provenance` types and reasons it does not recognize.

The second field is `model`, which sits beside `role` (`user` or `assistant`) and the `content` array of `text`, `tool_use` and `tool_result` blocks. On a captured assistant turn it names the serving model, for example `claude-opus-5-6`. It is `null` on user messages and on every assistant message that has `provenance` set.

History rewrites show these rules at work. If the client rewrites or compacts its history mid-session, as after context compaction, the transcript places a marker there and carries on with the new content the client sent. One exception applies to organizations with a finite retention period: when the new content contains assistant messages, everything up to and including the last of them is withheld, a second marker says so, and only the later user messages appear before the rest of the session.